Priya runs growth at a small meal-planning app. Her company tracks user behavior in Amplitude, but the one colleague who knew the tool well has moved to another team, and Priya has never worked as a data analyst. She wonders whether anything in the Claude ecosystem is built for someone in her position.

The Claude plugin marketplace on claude.com lists a plugin called Amplitude, and its purpose matches her gap. The listing opens with the phrase "Use Amplitude like an expert" and describes the plugin as a way to use Amplitude as an expert analyst would.

To look into it, Priya opens the plugin's page at https://claude.com/marketplace/plugins/amplitude. That page carries the description, an install entry, a count of installs, and a "View source" link to the plugin's source.